**Greying out a "no thinking" toggle per model**

*Our internal playground has a switch that sends thinking as disabled. I keep a hand-written list of which Claude models allow it. Can the API just tell me?*

It can. On October 5, 2026, the Claude Models API added `capabilities.thinking.types.disabled`. The field reports whether a model accepts this request setting, which turns thinking off:

```
thinking: {type: "disabled"}
```

Both endpoints began returning it: `GET /v1/models` when you list models, and `GET /v1/models/{model_id}` when you look up a single one. For your playground, read `capabilities.thinking.types.disabled` for whichever model the user selects and enable the switch only when the model accepts that setting. The hand-written list can then be replaced by the API's answer.